# Worked example: what counts toward the `auto` threshold

A team builds an agent with the Claude Agent SDK and sets `ENABLE_TOOL_SEARCH=auto`. In this mode, tool search (loading tool definitions on demand) starts off. Definitions load upfront until those that can be deferred reach 10% of the model's context window.

The agent has tools from a remote MCP server, tools from a custom SDK MCP server, and the built-in tools. Tool search applies to registered tools from both kinds of server, and the SDK measures them against one combined threshold, not one per server.

| Tool group | Counted? |
| :- | :- |
| Remote MCP tools not marked `alwaysLoad` | Yes |
| Custom SDK MCP tools not marked `alwaysLoad` | Yes |
| MCP tools marked `alwaysLoad` | No |
| Built-in tools that load on demand | Yes |
| Core built-in tools such as Bash, Read, and Edit | No, they load upfront |

Suppose the counted groups total 7% of the context window. Under `auto`, that is below 10%, so everything loads upfront. The team can switch to `auto:5`, a value of the form `auto:N` that sets a custom percentage. The same 7% then passes the 5% threshold and tool search activates. A lower N activates it sooner.

Two things can make the behavior differ from this arithmetic. A mod in one of the team's plugins can defer a tool or load it upfront, which changes the total. And once `auto` has activated tool search, it can stay on in that conversation even if the deferrable definitions later drop below 10%.